Diego is drafting three starter alerts for Claude Code across his company: repeated failed sign-ins, tool servers that won't connect, and add-ons installed from unofficial places.

Each maps to one OpenTelemetry event that Claude Code emits. The `auth` event records the `/login` and `/logout` commands, with `action`, `success`, and `error_category`. The `mcp_server_connection` event records an MCP server connecting or failing, with `status`, `server_name`, `is_plugin`, and `error_code`; `server_name` is present when `OTEL_LOG_TOOL_DETAILS=1` is set. The `plugin_installed` event records a plugin install and its source, with `plugin.name`, `marketplace.name`, and `marketplace.is_official`.

For the third alert, Diego checks `marketplace.is_official` and uses `marketplace.name` to see where the plugin came from. The alert rules themselves live in his SIEM.